A `type: cloud` environment in Claude Managed Agents (beta) gives each session a sandbox, a fresh Linux container, that already has software in it. The preinstalled set includes common language runtimes, databases and command-line tools. For other software, the environment's `packages` field installs packages into the sandbox before the agent uses it. Under `limited` networking, that field also requires `allow_package_managers` to be `true`.